**I keep mixing up compaction, clearing and memory. Aren't they all just ways to shrink the context?**

All three make the context window more efficient on the Claude API, but each does something different with the information. Compaction compresses the whole window when it grows too large, replacing the conversation with a summary that is lossy by design. Tool-result clearing works inside the window and drops stale data that the agent could fetch again, such as old file contents, while keeping the record that the call happened. Memory moves information out of the window into storage you implement, so it survives across sessions. As a rough mental model, compaction compresses, clearing drops and memory moves out. Compaction (`compact_20260112`) and clearing (`clear_tool_uses_20250919`) each use a beta header, while the memory tool (`memory_20250818`) needs none.